`workflow_run_phase_id` is the field by which a `workflow_run.phase_started` event in Claude Managed Agents (beta) names a phase of a workflow run, one execution of an agent-written multi-agent program. The readable names come earlier, in the `phases` list of `workflow_run.created`. Store them under the pair of run ID and phase ID, then look the pair up when a phase starts. The API doesn't guarantee that the ID appears in `phases`, so this Python code, which loops over the session's event stream, prints the raw ID when the lookup fails.

```python
phase_names: dict[tuple[str, str], str] = {}

for event in stream:
    match event.type:
        case "workflow_run.created":
            for phase in event.phases:
                phase_names[event.workflow_run_id, phase.id] = phase.name
        case "workflow_run.phase_started":
            phase_id = event.workflow_run_phase_id
            key = (event.workflow_run_id, phase_id)
            print(f"  Phase: {phase_names.get(key, phase_id)}")
```